Amara's laptop went to sleep while Claude was halfway through writing a database migration plan. After waking it, she sees that the job appears frozen, and she's about to discard it and submit the request again.

Opening it is enough. A Claude Code background session that was mid-response when the machine slept can come back unresponsive. When you open a session that has stopped responding, the supervisor, the separate process that runs background sessions, restarts the session's process. The session then continues the interrupted response from where it left off.

Amara opens agent view, the research preview screen that lists background sessions:

```bash
claude agents
```

She selects the stuck row with the arrow keys and presses `Enter` to open it, and the migration plan picks up at the point of interruption.